**Do messages from my own hooks skip Claude Code's inbound controls?**

*If a hook posts back to its own session's inbox socket, is it filtered like a message from some other session?*

Mostly yes. Anything arriving on the socket passes through the same inbound controls as other peer messages, including the `crossSessionInbound` setting. There is one exception. When no `crossSessionInbound` value applies, Claude Code delivers a message it can verify came from the session's own child processes, such as a hook or a Bash command.

Verification relies on process evidence or on the `CLAUDE_CODE_MESSAGING_TOKEN` value sent in the connection's opening auth line. If neither works, the message is handled as one that asserts no permission class. A session that bypasses permission prompts then holds it for your approval.